**Q: I'm sketching a product roadmap rather than writing code. What sorts of features can be built on frame processing in the Zoom Video SDK for Web?**

Frame processing is done with `VideoProcessor`, a class that intercepts and modifies video frames before transmission. The Video SDK Web reference in the partner-built Zoom plugin lists five use cases for it:

| Use case | What it covers |
|---|---|
| Face detection | Bounding boxes, landmarks |
| AR effects | Glasses, hats, masks |
| Beauty filters | Skin smoothing, color correction |
| Overlays | Text, logos, watermarks |
| Real-time translation | OCR plus a translation overlay |

For two of these the reference includes sample code: a text overlay drawn with `ctx.fillText`, and face bounding boxes found with the face-api.js library.